**Four Measures of Latency in Claude API Applications**

Latency in an application built on the Claude API is judged per completed task, and the wait that counts is the one the application's users actually feel. Four measures describe where such a wait comes from.

*Time to first token (TTFT)* runs from the moment a request is sent until the response starts. The clock stops at the first token of any kind, so a thinking token ends it just as a text token does. TTFT has two parts: a floor that depends on the model, and the time needed to read whatever portion of the prompt is not cached.

*Time to first visible output* runs until something a person or the application can use arrives. That is either the first text or the start of a tool call.

*Time to finish*, which some teams abbreviate TTLT, runs until the response is complete. In an agent, the relevant span is larger than one response: it covers the whole task, meaning every call in the loop together with everything that happens between those calls.

*Output speed*, expressed in output tokens per second (OTPS), is the rate at which the response arrives between its first token and its last. Thinking tokens are counted in that rate.

The first three measures are durations that share a starting point and end at different events, while the fourth is a rate. Naming them separately lets a developer say which part of a wait is long: the start of the response, the arrival of usable output, the pace of generation, or the completion of the work.